**Glossary: four Messages API code-change jobs and their subcommands**

Several jobs that involve changing or writing Messages API code have a dedicated subcommand in the `claude-api` Agent Skill, which provides Claude with reference material for building on Anthropic's surfaces. Each entry defines a job and names the command.

**Model migration.** Moving an application to a newer Claude model. Such a move can involve breaking changes and shifts in behavior, and `/claude-api migrate` guides the developer through both, step by step.

**Preserved thinking migration.** Dealing with edits to conversation history that invalidate `thinking` blocks. The subcommand `/claude-api preserved-thinking-migration` has three parts to its work: finding those edits, measuring them and fixing them. Despite the similar name, it addresses a different problem from `migrate`.

**User profile setup.** Changing code so that it creates user profiles and attributes requests for end customers, meaning the people or organizations who use Claude through the developer's product. Use `/claude-api user-profiles`. It is found in the skill bundled with the latest version of Claude Code.

**Customer ZDR eligibility.** ZDR stands for zero data retention. The job is writing code that checks which end customers are eligible for it, and the command is `/claude-api customer-zdr-eligibility`. The latest version of Claude Code is required. With telemetry off, the subcommand isn't available, and the same holds when Claude Code runs through a cloud platform or through a Claude apps gateway.

The four commands as typed:

```text
/claude-api migrate
/claude-api preserved-thinking-migration
/claude-api user-profiles
/claude-api customer-zdr-eligibility
```